# Reading a Fixture File in the On-Call Kit: PM-INC-2005.md

The On-Call Kit, published by Anthropic in the GitHub repository anthropics/oncall-kit, includes test fixtures under `test-fixtures/corpus/postmortems/`. A test fixture is sample data kept in a repository, and a postmortem is a write-up of an incident after it ends. One of these fixtures, `PM-INC-2005.md`, is short enough to read in full:

```markdown
<!-- Copyright 2026 Anthropic PBC -->
<!-- SPDX-License-Identifier: Apache-2.0 -->

# Postmortem: INC-2005 silent coverage loss (FICTIONAL)

Green pipelines while 9% of tests silently stopped running for 3 days.
Detection was a developer noticing. Action items: track executed-test
count (done, 06-01); consider alerting on count drop (open).
```

**The heading.** The word FICTIONAL in parentheses settles how to read everything below it. INC-2005 is not a record of a real incident, and its numbers are sample data.

**The invented failure.** In the story, pipelines kept reporting green while 9% of the tests quietly stopped running, and this lasted 3 days. The title calls it "silent coverage loss."

**How it was found.** According to the fictional account, detection came from a developer who noticed the problem.

**The follow-ups.** Two action items appear, each with a status. Tracking the count of executed tests is marked done, dated 06-01. Considering an alert for when that count drops is still marked open.

**The header comments.** The two lines at the top carry a 2026 Anthropic PBC copyright and the Apache-2.0 license identifier, the same pair that opens the repository's `README.md`.